**Q: We're a small shop with no docketing software. Some of our marks are in a spreadsheet, and honestly some dates are blank. Can we still start the portfolio tracker in Anthropic's `ip-legal` plugin?**

Yes. When no IP management system is connected, the initialise mode of the `/ip-legal:portfolio` skill (in the claude-for-legal repository) tells Claude to ask for your spreadsheet or export and import what is present. Any asset missing a registration date or a grant date gets flagged as `unknown` for deadline computation, so the rows with those dates blank will land in that group.

If you had nothing at hand at all, the skill would walk through the assets interactively, asking for each one's type, jurisdiction, number, key dates and owner.